Mei-Ling builds a spreadsheet assistant for accountants. Ordinary questions go through without trouble, but whenever a request has Claude run code to total a ledger, the API answers with a 400 error. All of these requests are marked for the customer to pay.

Her app uses linked billing, the beta feature through which a customer links its Claude Console organization to a platform and Anthropic bills that customer directly. Customer-paid requests under linked billing can't use billable code execution, and the API rejects them with a 400. The fix is to send those requests as platform-paid, which means leaving out `billing_policy` so that Mei-Ling's own organization pays. Because the payer is chosen per request, plain questions can stay customer-paid. She should also tell customers which features bill their organization, since not all of them now do.